**Which response will the next turn build on?**

Every continue request on a Claude message thread (beta, header `message-threads-2026-08-12`) points back to one response `id`. The SDK helper fills that value in for you, but you can look it up, for example to match a log entry with a request. PHP code calls `$thread->previousMessageId()`, Java calls `thread.previousMessageId()`, and Go calls `thread.PreviousMessageID()`. C# reads `thread.PreviousMessageID`, TypeScript reads `thread.previousMessageId`, and Python reads `thread.previous_message_id`.